Unit length is a property of the embeddings Voyage AI produces, and it simplifies the choice of metric when configuring a vector search. Since the vectors are normalized to length 1, cosine similarity and Euclidean distance rank documents identically, and cosine similarity gives the same result as the dot product. Any of the three works. Where computation speed is the deciding factor, dot-product similarity is the one that can be calculated faster than cosine similarity.